Logs for a board-game café's reservation agent print only bare session IDs, and the owner's nephew, who maintains it, wants a clickable link to each run instead. Every Claude Managed Agents session has a trace URL built from two parts, the workspace and the session ID. In TypeScript, he can log it right after `client.beta.sessions.create` returns:

```typescript
console.log(`Trace: https://platform.claude.com/workspaces/default/agents/sessions/${session.id}`);
```

The `default` segment fits when the API key is in the Default workspace. If the café's key belongs to another workspace, that workspace's ID replaces `default`:

```typescript
console.log(`Trace: https://platform.claude.com/workspaces/${workspaceId}/agents/sessions/${session.id}`);
```

Here `workspaceId` is his own variable holding that ID, while `session.id` comes from the awaited session object. The rest of the path, `/agents/sessions/` followed by the session ID, is the same in both cases.